Lucia, a real estate agent, signed up for Claude Pro through the App Store and does nearly everything on her phone between showings. She wants to keep writing listings after her limit runs out, and she'd like her balance to refill itself, but she can't find that option in the app.

Usage credits let Pro, Max, and Ultra subscribers continue past their included limits at standard API rates. People who subscribed through the App Store or Play Store can use them too: in the Claude mobile apps, where in-app purchases are available, Lucia can buy usage credits and set a spend limit. The refill she is looking for is auto-reload, which buys more credits when the balance falls below a threshold, and it is only available on the web. The mobile app doesn't offer it.